Home is a page in Claude's organization settings for admins on the Team and Enterprise plans. It gathers the next steps for an organization in one place. An admin who opens Home can see, on a single page, what to do next for the organization they manage. The claude.com changelog announced it with the line "Home puts next steps for your organization on one page."